Entering the Claude 4 Invite Sweepstakes, Anthropic's referral promotion held from May 22 to June 4, 2025, began with two steps. A user first logged into their Claude.ai account and then navigated to https://claude.ai/invite. That page showed the user's unique referral link, which new people used when signing up so that the referring user could earn sweepstakes entries.